A session in the Claude Managed Agents beta keeps the set of repository skills that it found when it began. The scan of the mounted repository's root `.claude/skills` directory happens a single time, and a fix to a `code-review` skill pushed mid-session takes effect only in a session created afterward. What the scan sees is the checked-out state of the repository. That is the default branch unless the `github_repository` resource selects a particular branch or commit through its `checkout` field (`Checkout` in C# and Go).